On Monday morning a recruiter asks Claude in Slack to tidy up a job description, as she did the week before. The reply reads "Claude Tag has been turned off for your Claude organization…". A colleague tries in another channel and sees the same thing.

Claude Tag is the product behind `@Claude` mentions in Slack, and it has a switch named **Enable Claude Tag in Slack**. This message means that switch is off for the Claude organization.

Turning it on is a job for an Owner of the Claude organization. The recruiter forwards the message to one, who goes to `claude.ai/admin-settings/claude-tag` and turns on **Enable Claude Tag in Slack**. Quoting the exact wording helps the Owner, because other notices, such as the one about Routines not being enabled, have different fixes.